A recipient whose GitHub account has no read access to a session's repository may find a shared Claude Code session link closed to them. Ask that person to connect a GitHub account that can read the repository. The cause is the repository access requirement, which Enterprise and Team plans place on shared cloud sessions and which Max, Ultra, and Pro users enable with the **Require repository access to view your shared sessions** toggle, off by default.